The founder of a two-person code-review startup is drafting next quarter's budget. The product runs on Claude Opus 5, and the spreadsheet assumes that moving to the newer Opus model will raise the bill. The founder also wonders whether the newer model has a speed option to experiment with.

The per-token assumption is backwards. At its launch on September 22, 2026, Claude Opus 5.5 (`claude-opus-5-5`) was priced at $4 / $20 USD per MTok (million tokens), while Claude Opus 5 was $5 / $25 USD. Both figures are 20 percent lower for Claude Opus 5.5.

On the second question, fast mode became available for Claude Opus 5.5 the same day. It came with two conditions: it was a research preview, and it was announced for the Claude API.